`system:serviceaccount:<namespace>:<service-account>` is the pattern of the `sub` claim in a Kubernetes projected service account token, the JWT a pod uses for Claude API Workload Identity Federation (WIF). The namespace comes first and the service account name follows. For a pod whose service account is `inference-worker`, whose namespace is `inference`, and whose token was projected with the audience `https://api.anthropic.com`, the token carries these claims:

```text
sub: "system:serviceaccount:inference:inference-worker"
aud: ["https://api.anthropic.com"]
```